**Q: I've shipped a few Zoom Meeting SDK apps but never recorded locally. Asking the host for permission is a method on the recording controller itself, correct? What else is on it?**

Correct: `RequestLocalRecordingPrivilege()` belongs to `IMeetingRecordingController`, the interface that handles local recording to MP4. The Windows local recording guide in the Zoom plugin for Claude lists six methods on it:

- `SetEvent(IMeetingRecordingCtrlEvent*)`
- `CanStartRecording(bool, unsigned int)`
- `StartRecording(time_t&)`
- `StopRecording()`
- `RequestLocalRecordingPrivilege()`
- `IsSupportLocalRecording()`

`SetEvent` attaches your event listener. In the guide's permission check, the app first calls `IsSupportLocalRecording()` and then `CanStartRecording(false, 0)`, where `false` means local recording and `0` means the current user. `StartRecording` takes a `time_t` by reference, and `StopRecording` takes no arguments.